A desktop app's sign-in stalls against one customer's Model Context Protocol (MCP) server. The engineer on support duty sees a bare 401 Unauthorized with no hint about where to authenticate, and she has been pasting addresses into a config file by hand.

SEP-985, an MCP proposal created on 2025-07-16 and now Final, introduced a fallback for this case. It concerns protected resource metadata, the document that points a client to the authorization server. The client first checks the 401 for a `WWW-Authenticate` header. If the header is absent, or lacks the `resource_metadata` parameter, the client requests the well-known path on the MCP server:

```
GET /.well-known/oauth-protected-resource
```

If the metadata is found, it supplies the authorization server URL. If not, the client aborts or uses pre-configured values. Because a Final SEP is a historical record, she should confirm the details against the current MCP specification.